An experiment at a ticket-resale marketplace sends some pricing conversations through a higher effort level. The pricing agent on Claude Managed Agents is saved with a geography pin, which fixes where its model requests are served:

```json
{"id": "claude-opus-5-6", "inference_geo": "us"}
```

For test sessions, the developer overrides `model` at session create with only the setting under test:

```json
{"id": "claude-opus-5-6", "effort": "high"}
```

This changes two things at once. A per-session override replaces the `model` object in full, so omitting `inference_geo` clears the agent's pin for that session. Its requests then follow the workspace's default inference geo at the time each is served.

An `inference_geo` inside an override is applied, just like `effort`, so the fix is to restate it:

```json
{"id": "claude-opus-5-6", "effort": "high", "inference_geo": "us"}
```

Sessions already created without the pin can't gain it, since it is fixed for a session's lifetime.